**I deleted a Claude Tag memory file, so the conversation it came from is gone too, right? If not, how do I delete just that thread?**

It isn't gone, and you can't delete that thread's record by itself. Claude Tag retains both channel memory and session transcripts. Deleting a memory file leaves the transcripts in place, and no control deletes a single thread's transcript.

The deletion controls work at larger sizes. Removing a channel's scope deletes that channel's transcripts, and disconnecting the Slack workspace deletes the workspace's Claude Tag data. Because cleanup is this coarse, admins should treat what Claude can reach as the boundary to design.